**What `prompt-audit` contributes to cutting Claude API spend**

`prompt-audit` is a `/claude-api` subcommand that audits the prompt surface (prompts, skills and tool descriptions) and yields a report and a proposed diff. It counts as a cost lever because prompts written for an older Claude model make a newer one over-work. In Anthropic's support-desk evaluation, prompts carried over unaudited cost noticeably more per ticket on the newer model with no change in accuracy. The audited versions were cheaper and, in one migration, more accurate. Skip the audit when the prompt surface is small and recently audited.